`doc-calls`, the call-tree block of the html-plan plugin in Anthropic's claude-plugins-community repository, lets the reader strike or comment on any marked row. The two buttons show on hover, or after a tap. Striking a row takes its subtree with it, and the reader's response lists the struck row. The `files` attribute adds a pane of files touched, and a template with a `for` attribute hangs any block off a row. The skill says to keep one tree under about 15 rows in a plan.

```html
<template for="symbol">…</template>
```